The ID is copied correctly, the key works elsewhere, and still an advertising network's developer gets "not found" when requesting security results for the top-level organization.

The Compliance API Security posture endpoint (`GET /v1/compliance/organizations/{organization_id}/security_posture`) expects the `uuid` of a linked organization, and naming the parent returns 404 `not_found_error`. Other ID problems give the same error: a value that is not a UUID, a nonexistent or deleted organization, one under another parent, or one that a single-organization key does not cover.

Availability causes 404s too. The organization may not be on Claude Enterprise, or Security posture may be unavailable to it, as with a Claude Console organization. Its Security posture page may be turned off, or the endpoint may not serve it. Finally, availability may not have been checkable, in which case a later request can succeed. List organizations provides the `uuid` values to use.